To find out which GitHub repositories a Claude Tag Bundle lets Claude write to, and which it only lets Claude read, an organization sends a GET request to `/v1/organizations/claude_tag/bundles/{bundle_id}/repositories`. Repositories come back under the names they carry at present. The answer is not a full inventory, since it excludes a personal account's repositories as well as any access that is currently unusable by Claude's GitHub App. This beta Claude API endpoint is named Get Bundle Repositories.